Enrollment in Anthropic's Development Partner Program takes effect for the organization as a whole. The program lets an eligible organization voluntarily share its Claude Code sessions with Anthropic to improve Anthropic's services, including model training, and the setting applies to all members of that organization. Every member is also informed that the organization has enrolled in the program.